**MRTR handling in the MCP Inspector**

The MCP Inspector drives multi-round tool results (MRTR) manually. MRTR is the modern-era (2026-07-28) pattern in which a tool returns `input_required` and the client retries `tools/call` after answering. Each round pauses at the pending-request modal, the dialog the web client opens whenever a request is waiting on you, and the round is tagged `input_required`. Your answer triggers the retry of the original request. In the Protocol view, all rounds are grouped as one MRTR conversation, and unrelated traffic stays outside that group.